**I saw "beta" next to the browser class in the Python SDK. So the whole browser use feature is still in beta?**

Only the SDK class is. Claude's browser use tool (`browser_toolset_20260801`) is a stable feature. The beta label belongs to the browser toolset class that Anthropic's Python and TypeScript SDKs provide.

Even so, the suggested way to begin is with the SDK toolsets, or with a partner's integration. You also have the option of handling the tool calls yourself: declare the toolset in a Messages API request, run each call Claude makes against your own browser automation, and return the results from your own code.